**Rotating an API key that my Claude Managed Agents use via a vault: do running sessions need a restart?**

They don't. To change a key, update it in the vault, which is where Claude Managed Agents securely store environment variables and credentials. Sessions that are already running pick up the new value on their next call. The agent's sandbox never contains the real key in the first place: it holds a placeholder, and the actual key is attached at the network boundary on requests to domains you have allowed. The vault is therefore the place where you make the change.